**Is there a quick test for whether a Claude offering is promptable?**

There is. Ask two questions about what an end customer (one of your own customers) can do in the offering:

1. Can they tell Claude what to do in their own words?
2. Can they get back whatever they ask for?

Two yes answers make the offering promptable. A no to either question, or to both, makes it non-promptable.

One condition applies to every no: it counts only if your product enforces it. A system prompt by itself doesn't qualify as enforcement, so the product needs guardrails. The result matters when you offer end customers Enterprise Frontier Safeguards (EFS) or, on certain models, zero data retention (ZDR).